**Getting a 409 when I add a second credential for the same MCP server, even with a different `display_name`. Why?**

The display name isn't what identifies a credential. In a Claude Managed Agents (beta) vault, each active credential needs a key that is unique within that vault. For MCP credentials the key is `mcp_server_url`; for environment-variable credentials it is `secret_name`. Your second credential repeats the first one's `mcp_server_url`, so the API returns a 409.

Uniqueness applies per vault and only among active credentials. You can place the second login in another vault, or archive the first credential, which purges its secret and frees the key. Separately, a vault holds a maximum of 20 credentials, a limit that covers all credential types.